**What argument does `CreateStreaming` expect?**

*Can I hand `client.Messages.CreateStreaming` my prompt, or does it want some kind of options object? I haven't used Claude from C# before.*

It takes a `MessageCreateParams` object, which holds the model, the token limit and the messages. A streaming request in the Claude API C# SDK looks like this:

```csharp
var parameters = new MessageCreateParams
{
    Model = "claude-opus-5-6",
    MaxTokens = 64000,
    Messages = [new UserMessageParam { Content = "Write a haiku" }]
};

Message message = await client.Messages.CreateStreaming(parameters).Aggregate();
```

Your prompt goes in the `Content` of a `UserMessageParam` inside `Messages`. The last line streams the request and returns the final `Message`. To handle events along the way, use `.CollectAsync(aggregator)` in place of `.Aggregate()`, not in addition, because each pass sends a new request.